**We have twelve support agents in one Claude Enterprise group. To give each of them a certain allowance, I multiply by twelve and set that as the group limit, correct?**

No, multiplying would give every agent twelve times the allowance you intended. A group spend limit in Claude Enterprise is a per-member default, and no pooled budget sits behind it. Each agent who inherits the limit is gated against their own spend alone, so the group limit should be the amount you want one person to have. In the Spend Limits API, members inheriting this way show `rbac_group` in the `source` field of their row from `GET /v1/organizations/spend_limits/effective`. An agent with a per-user override follows that override instead of the group default.